**Copying a console address from the browser into self-hosted Managed Agents settings**

A URL copied from the browser's address bar can end in a path, such as the `/agents` in `https://cma.example.com/agents`. A self-hosted Claude Managed Agents server doesn't accept that trailing part in its console address, which is limited to the scheme, the host, and the port. The setting in question is `console.url`, and the server log flags the mistake with `console.url carries a path`. Trim the value to `https://cma.example.com`, and follow the edit with a server restart.